**Q: Does `^` work for powers in the sample calculator from the Claude Cookbook tool evaluation notebook?**

No. In the sample report of the "Tool evaluation" notebook (September 10, 2025), the calculator tool rejected the caret for exponentiation, and the agent had to switch to `**`. This expression from the standard deviation task ran successfully:

```
(57.95918367346939)**0.5
```

The agent, run by a Python loop that sets `model = "claude-sonnet-4-6"`, raised the problem in its feedback on the sphere task. It recommended documenting the supported operators (`**`, `/`, `*`, `+`, `-`) and adding examples to the tool description that show proper syntax for exponentiation and other operations. It said those changes would reduce trial and error and make the tool more efficient to use.